The Query Routing Playbook of the partner-built Zoom plugin tells Claude how to handle ambiguity: if confidence is low, ask one focused question before final routing. It supplies two sample questions. The first is "Do you need embedded Zoom meetings, or a fully custom video session UI?" The second is "Is webhook latency acceptable, or do you require persistent low-latency events?" The playbook is a reference file of `zoom-general`, the skill that routes developer queries to specialized Zoom skills.